"Rewrite for portability", the second step in the Claude Code Migration Kit's 00b judge-setup prompt, has Claude convert portable tests (those expressible as an external call both implementations answer) into assertions that run against old and new code through the external interface. Inputs and expected outputs are the same for both, and results are diffed mechanically. Where the old code clearly has a behavior that no test covers, Claude writes a real-world scenario instead; a small harness of a handful of such scenarios diffed against the original is enough.